The fixes for a Sign in with Claude (beta) algorithm mismatch form an ordered list, and the app uses the first entry that fits. The list also applies when the app has no library.

1. Set the library or service to ES256, if it expects RS256 yet is able to verify ES256.
2. Switch the app to RS256 in the Claude Console, if ES256 verification is beyond the library or service.
3. Verify the ID token's signature yourself, if no library selects the key.